# True or false: five beliefs about EFS bucket checks

Enterprise Frontier Safeguards (EFS), in beta, can use customer-owned storage, and Anthropic checks those buckets. Each belief below is marked true or false.

**"The daily check always updates the status."** False. A daily check can be inconclusive. In that case neither the status nor the last-checked time changes, even when the bucket has stopped working.

**"`healthy: true` proves that an Amazon S3 bucket works today."** False. In the Admin API, `healthy` records whether the bucket passed its latest check, and `last_checked_at` records when that check ran. Both are set at activation, and again when the bucket passes Anthropic's check before it is attached as `safeguards_storage`. On Claude Platform, a daily check that reaches a result sets them too. A day with no result leaves them untouched, so a broken bucket can still report `true`.

**"A bucket that no workspace uses any more can still trigger a failure email."** True. A failed check on a **Draining** bucket (one that a workspace used before and none uses now) is usually reported by email like any other.

**"That email goes to the same people on every platform."** False. The usual recipients are the organization members who can manage encryption keys. On Claude Platform on AWS and on Claude Models on Google Cloud (Anthropic managed), the usual recipient is instead the person who completed the organization's setup.

**"The Amazon S3 bucket's own contents can reveal a failure."** True. The two Admin API fields shouldn't be trusted alone. While sending requests, watch whether new objects arrive under `slab/` or `safeguards-data/slab/`.